Claude Models on Google Cloud (Google managed), the partner-operated Google Cloud platform for Claude, offers global endpoints and multi-region endpoints starting with Claude Sonnet 4.5, Claude Haiku 4.5 and Claude Opus 4.5. A multi-region endpoint routes dynamically within a geographic area. The platform has a third type as well, regional endpoints, which it offers for Claude Sonnet 4.6 and earlier models.